Hana directs IT infrastructure and no longer writes code every day. One of her engineers forwards a workshop invitation, and she asks whether it is meant for managers at all, and which of her staff should go.

Anthropic aims its Claude Code, Level 2 workshop at technical individual contributors and leaders alike, from engineers and data scientists to engineering managers, directors and CTOs, in engineering, IT and infrastructure, data, AI or product. Hana's role is on that list. Experience is the other test. Attendees should have finished Claude Code, Level 1 or already use Claude Code hands-on, and they should have had early wins with it and be ready to hand it whole projects. She sends the engineers who meet those conditions and points newcomers to Level 1 first.